**Editing the instructions on every loop**

An on-call triage agent on the Claude API reads logs during outages, when minutes count. To hurry it along, the developer's loop rebuilds the top-level instructions before each request with a fresh line such as "6 minutes used."

Showing Claude the elapsed time is a reasonable idea: Anthropic's published runs finished sooner and cost less per task that way, for a small score cost. The placement is the mistake. The clock should never be delivered by rewriting `system`.

Leave `system` as it is and append the elapsed time as a new message after the newest user message. Where the model accepts a mid-conversation system message, use that form for the clock. Anthropic's Cost Optimization page has the recipe and figures. As with any change that trades score for speed and cost, the developer should validate it on the triage eval.